**Why MCP SDKs were sorted into three levels**

Users need an SDK that is well supported and has all the features, an improving SDK needs a visible route forward, and experimental projects need to get started without barriers to entry. The Model Context Protocol (MCP) tiering design met these three needs with one level apiece. The dependable, fully featured option is Tier 1, the improvement pathway is Tier 2, and the space for experiments is Tier 3. This reasoning came from SEP-1730, the MCP proposal on SDK tiers created on 2025-10-29.